Sending thinking blocks back to the Claude API follows one procedure: take the response's `content`, which includes the blocks of Claude's reasoning, and add it to `messages` as a single assistant message with nothing changed. When the next request returns tool results, this is required rather than optional, and every thinking block of the turn in progress has to be included.